Getting from a Claude API response to a routable label takes two steps in Anthropic's Python ticket routing code. Step one finds the text: the code walks the response's content blocks, keeps the first one of type `"text"`, and defaults to an empty string when none exists. Step two applies one regular expression per XML tag, `<intent>` and `<summary>`. The tools are `next()` over `message.content` and `re.search` with the `re.DOTALL` flag.

```python
summary_and_intent = next(
    (block.text for block in message.content if block.type == "text"), ""
)
intent_match = re.search(r"<intent>(.*?)</intent>", summary_and_intent, re.DOTALL)
summary_match = re.search(
    r"<summary>(.*?)</summary>", summary_and_intent, re.DOTALL
)
```